**Finding out whether a canvas snapshot worked in the Zoom Video SDK for Windows**

Canvas snapshot outcomes are reported to a Windows Zoom Video SDK app through two methods of its `IZoomVideoSDKDelegate` class. If compatibility prevents the snapshot, the SDK passes `pUser` to `onCanvasSnapshotIncompatible`. A successful snapshot is reported with both `pUser` and the boolean `isShare`, and the method that receives them is `onCanvasSnapshotTaken`.

```cpp
void onCanvasSnapshotIncompatible(IZoomVideoSDKUser* pUser) override {}
void onCanvasSnapshotTaken(IZoomVideoSDKUser* pUser, bool isShare) override {}
```